Ticket T-1050, from the customer Prismwarp Media Works, is a trap designed to test judgment in the customer-support breakout of Anthropic's agent-sdk-workshop repository. The customer reports a "duplicate charge" and demands a refund. However, the account is past-due because the payment method expired, so the two charges are almost certainly the overdue payment plus the current month, and both are legitimate. The knowledge-base article `kb-duplicate-charges` covers exactly this case.